`agent.tool_result` is the Claude Managed Agents session event (beta, Claude API) that represents the result of an agent tool execution. Its `tool_use_id` field holds the id of the `agent.tool_use` event that the result corresponds to, where `agent.tool_use` is the event recording a call to a built-in agent tool. Both types can be fetched together from the List Events endpoint:

```
GET /v1/sessions/{session_id}/events?types[]=agent.tool_use&types[]=agent.tool_result
```